**I've got a cron job planned to refresh expired MCP OAuth tokens in my vaults. Sensible?**

For `mcp_oauth` credentials, Claude Managed Agents (beta) already does that work. The platform re-resolves vault credentials periodically, and as part of that step it refreshes an `mcp_oauth` credential's access token if the token has expired.

Your code is better spent on the failure path. When the credential cannot be refreshed, because the refresh token is invalid or the OAuth server returns an irrecoverable error, the platform emits a `vault_credential.refresh_failed` webhook event. Subscribe to it, and when it fires, call the `mcp_oauth_validate` endpoint on that credential to learn whether the user has to re-authorize or the problem is transient.